The code-modernization plugin for Claude Code does not approve its own discrepancies. If its proof, which checks that the new code behaves like the old, finds a difference, only a person can accept that difference, and acceptance is given once per input. The changelog for version 1.0.0 states that such a difference is accepted "once per input by a person, never by the tool."